Ingrid owns a small pottery studio and has just linked a booking tool that was not on the supported list for her cash forecast. She wonders whether it now plays by special rules or needs extra sign-offs.

The cash-flow-snapshot skill in Anthropic's Small Business plugin answers this directly. An unlisted tool gets connected through `build-connector`, which checks the connector directory first and uses Zapier otherwise. Once the connection exists, the tool joins the skill like any other optional connector, under the same approval gates.

An approval gate is a pause for the owner's permission before an action. The cash-flow-snapshot skill is read-only and has no approval gate before generating the forecast, and Ingrid's booking tool falls under that same arrangement.